**Removing a spend limit from Go code**

An organization spend limit that is no longer wanted is removed with an HTTP DELETE to /v1/organizations/spend_limits/{spend_limit_id}. In the Anthropic Go SDK, the limit's ID is passed as a plain string after the context, and the call answers with a `*anthropic.BetaOrganizationSpendLimitDeleteResponse` and an `error`. The operation sits in the beta namespace as `client.Beta.Organization.SpendLimits.Delete`.

```go
// spendLimitID is a string holding the limit's ID
deleted, err := client.Beta.Organization.SpendLimits.Delete(ctx, spendLimitID)
if err != nil {
	return err
}
```